Boarding staff at a ferry terminal ask an assistant for the total of foot passengers and vehicle passengers. The Go backend has computed the sum that Claude requested, and the developer is about to assemble the reply structure field by field.

The Claude Go SDK has a constructor for it. `anthropic.NewToolResultBlock` takes three arguments, namely the tool use ID, the content and an `isError` boolean, and returns a ready `ContentBlockParamUnion`:

```go
result := fmt.Sprintf("%d", in.A+in.B)
toolResults = append(toolResults,
    anthropic.NewToolResultBlock(block.ID, result, false))
```

`block.ID` is the `tool_use_id`, which identifies the call being answered. The content is a string, so the integer total is formatted first, with `in` holding the decoded arguments. Passing `false` marks a successful call. The collected blocks then go back to Claude in a user message.